A QA lead is checking a bug fix submitted to the Anthropic SDK for Ruby. The patch changes how a piece of code behaves, the existing test suite passes, and no new test was added. Searching the repository, she also finds the same logic duplicated in a second file that the patch did not touch.

Both observations match items in `REVIEW.md` of anthropics/anthropic-sdk-ruby that reviewers report as Important. A behavior change needs a test that fails before the change and passes after it; a suite that was green before and stays green does not show that. Separately, "a fix made to one copy of logic that exists more than once" is reported too. She asks the author for a test that fails on the old code and passes on the new, and flags the second copy that still carries the bug.